The conversation in which an employee is told of a termination belongs to the manager, not to the plugin that reviewed the case. Deciding whether to terminate is likewise outside the tool's job, which is limited to checking that decision. Anthropic's `termination-review` skill, part of the employment-legal plugin in the claude-for-legal GitHub repository, states both of these boundaries among the things it does not do.